**Starting mode of a session resumed from an SSH host**

A session picked with `/resume` from a Linux or macOS SSH host (Amazon Bedrock, Claude Desktop 6.28899.6 or later) starts in the mode that the new session would have started in. The one exception is Bypass permissions, which becomes Accept edits. The user can change the mode afterward. As a result, the first message can run in Auto mode on a Claude Code conversation that the user hasn't read, and Auto mode is no guard against what the session file holds.